For a hiking-trip planner on .NET, a developer has hand-written code that reads Claude's request for a forecast, calls a function, posts the answer back and repeats. The beta tool runner in the Claude API's C# SDK does this cycle automatically.

Each tool is a `BetaRunnableTool` with a `Name`, a `Definition` (a `BetaTool` holding `Name`, `Description` and `InputSchema`) and a `Run` delegate that reads arguments from `toolUse.Input`. In this example, `CallExternalWeatherService` is the application's own function.

```csharp
var client = new AnthropicClient();

var tool = new BetaRunnableTool
{
    Name = "get_weather",
    Definition = new BetaTool
    {
        Name = "get_weather",
        Description = "Get the current weather in a given location.",
        InputSchema = new InputSchema
        {
            Properties = new Dictionary<string, JsonElement>
            {
                ["location"] = JsonSerializer.SerializeToElement(new { type = "string" }),
            },
            Required = ["location"],
        },
    },
    Run = async (toolUse, cancellationToken) =>
    {
        return await CallExternalWeatherService(
            toolUse.Input["location"].GetString()!,
            cancellationToken
        );
    },
};

var runner = client.Beta.Messages.ToolRunner(
    new MessageCreateParams
    {
        Model = Model.ClaudeOpus5_6,
        MaxTokens = 1024,
        Messages = [new BetaUserMessageParam { Content = "What's the weather in San Francisco?" }],
    },
    [tool]
);

Console.WriteLine(await runner.RunUntilDoneAsync());
```

`ToolRunner` takes the request parameters and the tool list, and `RunUntilDoneAsync()` runs the loop to its end.